**Token usage jumped after I added tools to my Claude API calls. Where's it coming from?**

Three pieces of content add tokens when you use tools:

* **The `tools` parameter:** the tool names, descriptions and schemas in your request count as input tokens.
* **`tool_use` content blocks:** these hold tool calls, and they appear in both responses and requests.
* **`tool_result` content blocks:** these carry a tool's result to the model in your requests.

So long descriptions, large schemas and bulky tool results all raise the count. Separately from these three, the Claude API automatically includes a special system prompt that enables tool use whenever you use `tools`, and those tokens are also part of the request's cost.